# Code review: tenant API keys in a TypeScript Claude Agent SDK service

This service shares one container among several tenants, and each tenant supplies its own Anthropic API key. The submitted call:

```typescript
query({
  prompt,
  options: {
    cwd: tenantDir,
    settingSources: [],
    env: {
      ANTHROPIC_API_KEY: tenantKey,
      CLAUDE_CONFIG_DIR: configDir,
    },
  },
});
```

**The inherited environment is gone.** In the TypeScript Agent SDK, `env` replaces the subprocess environment, so this object drops `PATH` and every other inherited variable. Add `...process.env`. The Python Agent SDK behaves differently and merges `env` on top of what the process inherits.

**Order matters once the spread is there.** Set `ANTHROPIC_API_KEY` after `...process.env`, not before it.

**Nothing checks for a blank key.** With an empty or whitespace-only tenant key, the session can run on one of our credentials. Refuse it before calling `query()`.

**Auto memory is still on.** `settingSources: []` skips user, project and local settings, but auto memory at `~/.claude/projects/<project>/memory/` reaches the system prompt anyway. Turn it off in `env`.

Revised:

```typescript
if (tenantKey.trim() === "") throw new Error("Missing tenant API key");

for await (const message of query({
  prompt,
  options: {
    cwd: tenantDir,
    settingSources: [],
    env: {
      ...process.env,
      ANTHROPIC_API_KEY: tenantKey,
      CLAUDE_CONFIG_DIR: configDir,
      CLAUDE_CODE_DISABLE_AUTO_MEMORY: "1",
    },
  },
})) {
  // ...
}
```

**The container needs review too.** A credential such as `ANTHROPIC_AUTH_TOKEN` that ranks higher in authentication precedence can still win over the tenant's key. Remove our own credentials from the container, including saved logins and credentials in managed settings. Remove provider variables such as `CLAUDE_CODE_USE_BEDROCK`, which override even a valid tenant key. If a proxy adds our key to requests, switch that off for tenant sessions.